Getting the text of a report that a Claude Managed Agents agent saved, such as `brief.md`, is possible straight from the session's history, since each `write` tool call records the path and content in its input. An agent may write the same file more than once, so take the final match rather than the first. The history comes from `client.beta.sessions.events.list` in the Python SDK, under the `managed-agents-2026-04-01` beta:

```python
writes = [
    ev.input["content"]
    for ev in client.beta.sessions.events.list(
        session.id, limit=1000, betas=["managed-agents-2026-04-01"])
    if ev.type == "agent.tool_use" and ev.name == "write"
    and ev.input.get("file_path", "").endswith("brief.md")
]
brief = writes[-1] if writes else ""
```